# Grouping Claude traces by serving platform

To split Claude OpenTelemetry data by the platform that served each request, filter on one string that no span lacks. Requests on Claude Models on Google Cloud (Google managed) show `gcp.vertex_ai`. Requests on Amazon Bedrock, `bedrock-mantle` included, show `aws.bedrock`. All other platforms, such as the Claude API itself or Claude Platform on AWS, show `anthropic`. Both Claude API spans and Anthropic SDK spans hold this value in `gen_ai.provider.name`.